**Four installation settings a target can hold**

An organization-owned Plugin can be given one of four installation settings for the organization as a whole or for an RBAC Group: `auto_install`, `available`, `not_available` or `required`. In the Plugins API, which only Claude Enterprise organizations without HIPAA readiness enabled can use, the chosen value travels in the JSON body of `POST /v1/organizations/plugins/{plugin_id}/installation_settings/{target}`. The field that carries it in this Set Plugin Installation Setting request is `installation_preference`.

```json
{"installation_preference": "auto_install"}
```